With memory support enabled, a self-hosted worker in Claude Managed Agents needs the per-session `secret` of a work item when the session has memory stores attached. That secret can be missing because your spawn script never passed it into the sandbox, or because your organization doesn't have memory on self-hosted enabled. Either way the work item fails. You can recognize the situation by `the work item carried no sessions token` in the worker log, an error that the Go SDK names `ErrSessionMemoryNoToken`.